Four of Claude Sonnet 5's effort levels map to distinct kinds of work. Effort, set with `output_config.effort` in the Messages API, controls the tokens the model spends. `low` fits high-volume or latency-sensitive workloads, including chat and non-coding use cases. `high`, the default on the Claude API and Claude Code, fits complex reasoning, coding and agentic tasks where quality matters more than speed or cost. `xhigh` is for the hardest coding and agentic tasks. `max` is for the absolute highest capability, with no constraints on token spending.